EFS, Anthropic managed, and Legacy ZDR compare as follows. Enterprise Frontier Safeguards (EFS, in beta) is Zero Data Retention (ZDR): Claude's most capable models, automated safety monitoring run by Anthropic, and Sealed Safety Data (encrypted prompts, responses, and model reasoning) in your bucket in your cloud account. Anthropic managed is the default, with the same model tier and monitoring, but it places Sealed Safety Data in Anthropic-managed storage. Legacy ZDR retains no Sealed Safety Data, has no automated safety monitoring, and limits model and capability access.